# Design note: following a plugin's language server from launch to shutdown

A Claude Code plugin's `lspServers` config has optional fields for each stage of a language server's life. The starting point is this inline entry in `plugin.json`, which runs `gopls` for `.go` files and leaves the timing and restart fields unset:

```json
{
  "lspServers": {
    "go": { "command": "gopls", "args": ["serve"], "extensionToLanguage": { ".go": "go" } }
  }
}
```

**Launch.** `args` supplies the server's arguments, `env` its environment variables, and `workspaceFolder` its workspace folder path.

**Initialization.** `initializationOptions` travels in the initialize request. How long Claude Code waits for the reply is set by `startupTimeout`, a positive integer of milliseconds. A server that runs past a configured limit is stopped. The entry above sets none, so Claude Code waits until `gopls` answers.

**Normal work.** `settings` reaches the server through `workspace/didChangeConfiguration`. `diagnostics`, which defaults to `true`, decides whether diagnostics are pushed into context after edits. `requestTimeout`, available from Claude Code v2.1.288, bounds the wait for an answer to a request. It is also a positive integer of milliseconds, and its default of `60000` makes an unanswered request fail after 60 seconds.

**Failure.** A crashed server is restarted unless `restartOnCrash` is set to `false`, which leaves it stopped. That one switch also determines whether a restart follows a startup timeout, so it should be chosen together with `startupTimeout`. `maxRestarts`, zero or more, sets how many restart attempts happen before Claude Code gives up.

**Shutdown.** `shutdownTimeout` grants a positive integer of milliseconds for a graceful exit, and Claude Code terminates the server process once that time elapses. The default is `60000` on Claude Code v2.1.333 or later.